**Decision guide: static model table or Claude Models API call?**

A cached table of Claude models is a snapshot. The Models API, part of the Claude API, reports live capability data: context window, max output tokens, and support for features including thinking, vision, effort and structured outputs. When the answer has to be current, query the API. The kind of question determines which call to make.

*"What is the context window for this model?"* Retrieve that one model with `models.retrieve` and read `max_input_tokens`.

*"Does this model support vision, thinking or effort?"* Retrieve it and inspect its `capabilities`.

*"Which models support this feature?"* Call `models.list` and filter the results.

*"Can the application pick a model by capability at runtime?"* Yes. The same list-and-filter approach yields candidates while the program is running.

A filter in the Anthropic Python SDK looks like this:

```python
[m for m in client.models.list()
 if m.capabilities and m.capabilities.thinking.types.adaptive.supported
 and (m.max_input_tokens or 0) >= 200_000]
```

The result contains only models that support adaptive thinking and offer a context window of 200,000 tokens or more. The loop runs over the page object that `client.models.list()` returns, which auto-paginates. Do not iterate over `.data`.

The choice of SDK language does not change the plan between Python and TypeScript. The Anthropic TypeScript SDK names its methods the same way, `models.retrieve` and `models.list`, and iterating its list result also moves through the pages automatically.